**Tools in a streamed Claude request from PHP**

*Q: Hi all! I'm building a stock checker on Claude in PHP. Can I pass tools while streaming, and can I run my function directly on the arguments I get back?*

Tools work with streaming. `createStream` in the Claude PHP SDK takes a `tools:` named parameter (named parameters need v0.5.0 or later):

```php
$stream = $client->messages->createStream(
    model: 'claude-opus-5-6',
    maxTokens: 64000,
    tools: $tools,
    messages: [['role' => 'user', 'content' => 'Check the stock level of item A-100']],
);
```

`$tools` holds your tool definitions. Feed the events to `Anthropic\Lib\Streaming\MessageAccumulator`, which builds the final message with the tool input (the arguments) already parsed.

Don't run your function on that input unchecked, though. If the tool input isn't valid JSON, it comes back empty, so validate it before executing the tool.